**I've been burned by models that didn't balance in the out years. Does the initiating-coverage skill do anything to catch that?**

Yes. The balance sheet template in Task 2 of the initiating-coverage skill (equity-research plugin, anthropics/financial-services) ends with a Balance Check row. The rule is that Total Assets must equal Total Liabilities + Equity for each year, which in the template means every column from 2021A to 2029E, estimated years included. The template shows OK in each column of that row. The skill tells Claude to flag any imbalance in red, which matches its color coding, where red text marks errors or flags that should be resolved.